`validate-agent.sh` is the script that the plugin-dev plugin's AI-Assisted Agent Generation Template uses to check the structure of an agent file generated with Claude. The template says to always validate generated agents and pairs the script with a second check, which is testing with realistic invocation phrasings to confirm that triggering works.

```bash
# Validate structure
./scripts/validate-agent.sh agents/your-agent.md

# Check triggering works
# Test with realistic invocation phrasings
```